The "Claude Code: Foundations" webinar from Anthropic teaches how to show Claude Code the way a codebase works. The file `claude.md` serves as the project briefing. The commands `/init` and `/clear` are used to manage context. Skills, plugins and sub-agents encode a team's standards and best practices.